**Why Claude Code skipped `Bash(ls) x`**

An entry such as `Bash(ls) x` under `permissions.allow` has no effect in Claude Code, which reports it as "Malformed Tool(content) rule" and keeps the rest of the file working. The trailing ` x` is the fault, since nothing may come after the closing ")". Parentheses within the content are not a problem, because Claude Code treats them as literal characters. Every permission rule has to match one of two shapes: a bare tool name, written `Tool`, or a tool with content, written `Tool(content)`.